In a Claude Enterprise organization, an API key carrying the `write:members` scope can sign out a member who is an owner or holds owner permissions. When the key or token sent to `POST /v1/organizations/users/{user_id}/sign_out` cannot sign out such a member, the Claude platform's beta organization Users API returns HTTP status 403 with the error code `cannot_sign_out_owner`.